**I'm new to this. What do I need to gather before Claude can write our organization's impact report?**

Claude needs your program metrics, uploaded as spreadsheets (XLSX files, for instance), databases or documents. The usual set includes:

- participant enrollment and demographics
- attendance or engagement tracking
- pre/post assessment scores, meaning results measured before and after the program, or other skill development measures
- volunteer or staff hours
- program satisfaction surveys
- financial data: revenue sources, expenses and cost per participant
- qualitative feedback from participants or their families

This upload is the required context for the task. With the data in hand, Claude can analyze outcomes, identify patterns and base the report's narrative on real results.